`allow_mcp_servers` is a setting in an environment's networking configuration in Claude Managed Agents (beta). It matters under `limited` networking, where session creation compares the host of each Model Context Protocol (MCP) server declared by the agent with the `allowed_hosts` list. A host missing from that list makes session creation fail with a 400 error. Setting `allow_mcp_servers` to `true` turns this check off.